**How to have claude.ai skills ready in a non-interactive Claude Code run**

Claude Code terminal sessions (v2.1.273 or later) download the skills enabled for your claude.ai account in the background. A short non-interactive run can finish before a newly added skill arrives, and a later session then downloads it. These steps cover a scripted run.

**1. Make the run wait.** On a machine that has not synced your skills before, set this variable so the run waits for the skill list before it answers the prompt:

```bash
export CLAUDE_CODE_SYNC_SKILLS=1
```

**2. Know which blockers apply only while the variable is unset.** Without `CLAUDE_CODE_SYNC_SKILLS`, a session skips syncing when a profile or federation credential ranks above your login, or when you set `ANTHROPIC_AUTH_TOKEN`, `CLAUDE_CODE_OAUTH_TOKEN`, or `apiKeyHelper`.

**3. Rule out the blockers that the variable cannot lift.** Whether it is set or not, these terminal sessions do not sync:

- one with only `CLAUDE_CODE_OAUTH_TOKEN` and no account in `~/.claude.json`
- one with no claude.ai credential, for example only an API key
- a Claude apps gateway session
- one on a third-party provider such as Amazon Bedrock
- one with `CLAUDE_CODE_DISABLE_NONESSENTIAL_TRAFFIC` set
- one in bare mode or started with `--safe-mode`
- one where managed settings lock skills to plugin sources
- one started with a `--setting-sources` list that omits `user`

If your script passes `--setting-sources`, keep `user` in the list. If it runs on Amazon Bedrock, step 1 will not bring the account's skills in.